An astronomy club's volunteer wants each observing-report run limited to five dollars, types `"5"` as the limit, and watches the assistant stop almost at once. The unit is the cause. In Claude Managed Agents, a session's `budget` object is a hard dollar cap on spend, but its `amount` is counted in cents: `"5"` is five cents, and `"500"` is $5. A session that reaches its cap pauses in the `idle` status. The corrected TypeScript call, with `currency` held in a variable, is:

```ts
const session = await client.beta.sessions.create({
  agent: agent.id,
  environment_id: environmentId,
  budget: { type: "limit", max_list_cost: { amount: "500", currency } },
});
```

Because the stalled session was created with a budget, its cap can still be changed or removed. A session created with no `budget` cannot gain one later.